Seeing more clearly where one stands financially, understanding patterns that one might miss alone, and thinking through decisions with answers based on real numbers are three aims that someone may bring to Claude when asking about money. Belvo's listing in the Claude marketplace names all three as things its connector helps with. That connector, which gives Claude the user's own financial information to draw on, is Belvo MCP.